A startup's first engineer has been asked to set up Claude for the founder, who is about to make three hires and needs help with offer letters and first-week plans. He wants to know exactly what to type. The tool for the job is Anthropic's HR Plugin, a people operations plugin designed primarily for Cowork that also works in Claude Code, and it installs with two commands run in order:

```bash
claude plugin marketplace add anthropics/knowledge-work-plugins
claude plugin install human-resources@knowledge-work-plugins
```

The first command adds the marketplace hosted in Anthropic's anthropics/knowledge-work-plugins GitHub repository. The second installs the plugin itself, whose name is `human-resources`; the part after the `@` sign names the marketplace that it comes from. With the HR Plugin installed, the founder has commands such as `/draft-offer` for offer letters and `/onboarding` for new-hire checklists.